`anthropic-workspace-id` is a header sent in the Claude Platform on AWS example request that creates a telemetry destination, which registers an OpenTelemetry collector for the organization. Its value comes from the `ANTHROPIC_AWS_WORKSPACE_ID` environment variable. The same request also sends `Content-Type: application/json` and `anthropic-version: 2026-10-21`. The Claude API and Google Cloud (Anthropic managed) examples for this operation do not include `anthropic-workspace-id`.

```bash
-H 'Content-Type: application/json' \
-H 'anthropic-version: 2026-10-21' \
-H "anthropic-workspace-id: $ANTHROPIC_AWS_WORKSPACE_ID"
```